**Order of steps before real customers connect**

Opening Linked billing, a beta feature of Claude Platform OAuth, to paying customers follows a sequence. First, link a test customer and check the connection in the Claude Console. Second, bill a Claude API request to it and check the bill there too. Third, have your product explain that customers are charged solely for Claude usage caused by them and their users within that product. Until the app is live, only people on its **Test users** list can link it, so the step that admits customers is publishing the OAuth app.